**Deciding who gets read access to the bucket**

"Only the flagged stuff ends up in there, right?" asks a teammate at a travel-itinerary startup, about to give the whole engineering group read permission on the bucket where Anthropic delivers conversation copies.

Those copies are Transcripts, part of Enterprise Frontier Safeguards (EFS), which is in beta. A Transcript is a copy of a prompt and response, and Anthropic writes it in a form your team can read. That sets it apart from Sealed Safety Data, which is encrypted in Anthropic's format and unreadable to you.

The teammate's assumption is wrong. Transcripts might include requests that never lead to a Safety Case, the record of identifiers and details such as status and policy categories that your team reviews. Ordinary trip-planning exchanges can therefore sit in the bucket as readable text, so plan who can read it before granting access.